An engineering director is asked by her board whether AI coding tools have measurably changed delivery at any large company. She wants figures with dates attached, not impressions.

Two such figures appear in Anthropic's case study of Doctolib, the European healthcare platform that uses Claude Code. Between January and September 2026, the average Doctolib engineer handled 47% more pull requests, the proposed code changes that teams review and merge. Over the same period, change lead time across Doctolib engineering fell by 25%. The first number measures volume per engineer and the second measures speed; the case study sums them up by saying that teams are shipping more and each change spends less time waiting. When she cites the figures, she should keep the January to September 2026 window and note that the 47% is an average per engineer.